**We're choosing between Google Cloud and AWS for hosting Claude. Does either rule out compaction that keeps the latest turns verbatim?**

Neither does. Keep-tail compaction, which summarizes older turns and sends recent ones after the summary word for word, is offered in beta on six platforms:

- Claude API
- Amazon Bedrock
- Amazon Bedrock (bedrock-runtime)
- Claude Platform on AWS
- Claude Models on Google Cloud (Google managed)
- Microsoft Foundry

The beta is named `compact-2026-09-04`. One platform has its own handling: on `bedrock-runtime`, the feature runs through the InvokeModel API and you send the beta in the request body. Supported models are not identical everywhere, so confirm that your model is covered on the platform you pick.